**Telling apart two low-balance messages on Claude Platform**

Two similar errors can appear for a Claude Console organization that receives the monthly API credits included with a Claude Max, Ultra, or Team plan. They point to different causes.

**From the Claude API:**

```text
Your credit balance is too low to access the Anthropic API. Please go to Plans & Billing to upgrade or purchase credits.
```

Requests return this text when the organization's balance is exhausted.

**From Claude Code:**

```text
Credit balance too low · Add funds: https://platform.claude.com/spending/billing
```

This one can show up while plan credits are still unspent. The credits cover the Claude API, Claude Managed Agents, the Claude Agent SDK, and the playground, but not Claude Code. When an organization holds nothing except plan credits and sends a request they don't cover, such as a Claude Code session, Claude Code displays this line.

**Questions to ask while diagnosing**

- *Did the plan end?* After a cancellation, a downgrade to an ineligible plan such as Pro, or a refund, no new credits are issued once the plan ends. Credits already received remain usable until their expiry date, so the balance can last a while and then not refill.
- *How is the organization billed?* For one invoiced through Anthropic sales, usage beyond the plan's API credits is billed as usual.
- *Which tool sent the request?* If it was Claude Code, the unused plan credits can't pay for it.